**Writing our upgrade runbook for self-hosted Claude Managed Agents on Docker Compose. The private CA is a one-off setup, so I can skip it, correct?**

Keep it in the runbook, because it has to be carried over at every upgrade. Before you start the new stack, do two things. Copy `ca.pem`, the file with your certificate authority's certificate, which belongs beside `docker-compose.yml`. Then repeat your edits to `docker-compose.yml`: uncomment the mount to `/etc/cma-server/ca.pem`, and if the `cma-server` service has its own `volumes:` list, add the mount there too.

This matters for risk detection email, since the SMTP server's certificate must be one that your Managed Agents server trusts.